**Review comments on a pull request: "Run our triage agent in a self-hosted sandbox"**

*Context:* the branch targets Claude Managed Agents on Claude Models on Google Cloud (Anthropic managed). Its description lists four steps: start the pre-built worker from the Go SDK, give it an Anthropic API key, use a memory store in the session, and adopt a beta feature that our first-party Claude API organization was selected for. Self-hosted sandboxes and memory stores are both in beta.

**Comment 1, worker (blocking).** The Go SDK's pre-built self-hosted worker doesn't support this offering. Swapping languages won't fix it, because the workers in the Python and TypeScript SDKs and in the `ant` CLI have the same limitation. We need to write our own worker that calls the Environments Work endpoints directly. Please look up the IAM permissions for environments and list the roles and permissions that the worker needs.

**Comment 2, credentials (blocking).** Remove the API key. Claude Models on Google Cloud (Anthropic managed) accepts no API keys, and that includes Admin API keys. The worker has to authenticate with Google Cloud credentials.

**Comment 3, memory (blocking).** On this offering, a self-hosted sandbox can't use memory stores. We have to pick one: keep the self-hosted sandbox and drop the memory store, or keep the memory store and run the session in a cloud environment.

**Comment 4, restricted beta (question).** Has the Anthropic organization that our Google Cloud setup created been given access to that feature? For betas limited to selected organizations, it needs access of its own.

**Verdict:** changes requested. Settle comment 3 first, since moving the session to a cloud environment takes it out of the self-hosted sandbox that comment 1 is about.